**Keeping the sidebar and the Console in agreement on a chat's title**

So that the browser sidebar and the Console describe a chat the same way, the Chat SDK × Claude Managed Agents quickstart in anthropics/claude-quickstarts stores the title on the Managed Agents session itself. Whatever the user types first in a new conversation doubles as that title. The page attaches it as message metadata in `useChat`, and the server-side bridge between the Chat SDK and Managed Agents picks it up and records it. The call that writes it is `sessions.update()`.